**`SessionCreateParams` as the home of a GitHub repository declaration**

`SessionCreateParams` is the request object that the Anthropic Java SDK passes to `client.beta().sessions().create(...)` to open a Claude Managed Agents session (beta). Besides naming the agent and the environment, it can declare a GitHub repository as a session resource. The repository is mounted as the session is created, which is how a session receives GitHub code to work on.

```java
var session = client.beta().sessions().create(SessionCreateParams.builder()
    .agent(agent.id())
    .environmentId(environment.id())
    .asyncTools(BetaManagedAgentsSessionAsyncToolsEnabledParams.builder().build())
    .addVaultId(vault.id())
    .addResource(BetaManagedAgentsGitHubRepositoryResourceParams.builder()
        .url("https://github.com/org/repo")
        .mountPath("/workspace/repo")
        .authorizationToken("ghp_your_github_token")
        .build())
    .build());
```